Branches whose names begin with `claude/` are what Claude creates for its changes during a Claude Code cloud scheduled task, a research preview feature that used to be called a routine. Every run begins by cloning the task's GitHub repositories, and a task can have more than one. You pick them at creation in the **Repository** row, located under **Trigger** or, when missing from that spot, on the **General** tab inside **Advanced settings**.